**Q: Our uptime dashboard shows 100% success for calls that use the Claude API's web search tool, yet users say some answers had no fresh information. The dashboard counts 2xx responses. What are we missing?**

The dashboard is measuring the wrong layer. When the web search tool hits an error, such as a rate limit, the Claude API still returns HTTP 200 and reports the failure in the response body. Look through the message content for `web_search_tool_result` blocks and check the shape of `content`. A successful search holds a list there. A failed search holds a single object of type `web_search_tool_result_error` with an `error_code`:

```json
"content": {
  "type": "web_search_tool_result_error",
  "error_code": "too_many_requests"
}
```

Count those objects as failed searches alongside your HTTP metrics.